**Enterprise Frontier Safeguards: workspaces that can't use it**

Enterprise Frontier Safeguards (EFS), in beta on Claude Platform, is not an option for every workspace. The Default Workspace can't have it selected. A workspace that handles protected health information (PHI) must not be moved to it. The Claude Console may also mark the **Enterprise Frontier Safeguards** card **Ineligible**. In that case, read the tooltip on the badge, which gives the reason and says what to do.